In Claude Managed Agents, the `auto` permission policy lets the server evaluate each tool call, and it is not a human checkpoint. When the server determines that a call is safe, the call runs before any person sees it, and its effects may not be reversible. For a tool whose calls a person must review before execution, set `always_ask` on that tool. This toolset does so for `bash`:

```json
{
  "type": "agent_toolset_20260401",
  "default_config": { "permission_policy": { "type": "auto" } },
  "configs": [
    { "name": "bash", "permission_policy": { "type": "always_ask" } }
  ]
}
```